**Q: I just took over our Claude Code setup. Is there any way for us to control which models our developers get offered when they go to pick one?**

Yes. Claude Code has a setting called `modelPicker` that lets an organization decide which models developers see under the `/model` command. With it, you curate the list as an ordered, labeled set of models, so the organization determines which entries are on the list, the order they come in and the labels they carry. Anthropic's changelog entry on the feature, titled "Organizations can curate Claude Code's model list and show contracted prices," illustrates it with Claude Code managed settings code that adds a labeled `modelPicker` list of Amazon Bedrock models.